A Python script that tags a photographer's image captions loads its JSON schema as a plain dictionary and hands it to the Anthropic SDK with `output_format={...}`. On the old laptop it runs. On a freshly set-up machine, it stops with a `TypeError`.

The new machine has a newer SDK. In the Anthropic Python SDK v1.0 and later, a schema dictionary passed as `output_format={...}` raises exactly that exception. Structured outputs, which make Claude's response follow a schema, now take a raw dictionary through the `output_config` argument, matching the Claude API's `output_config.format` field. That field works without a beta header, while the API's older `output_format` field is deprecated.

Only dictionaries trigger the error. Had the script defined its tags as a Pydantic model and passed it as `output_format=Model` to `parse()` or `stream()`, it would have kept working unchanged.